**Reference tour: the Project settings screen of a Claude project**

A Claude project (public beta on Pro, Max, Ultra, Team, and Enterprise plans) is a conversation in which Claude coordinates tasks as threads. Its configuration is edited at claude.ai/code or in the desktop app; `settings.json` is not where it is changed. Two entry points open **Project settings**: the **Settings** item in the project's sidebar menu, and the gear in the project header.

Changes are saved as you make them. While you are typing in a text field such as the goal or the instructions, the field displays **Save changes** and **Discard** until you leave it.

| To change or see this | Use | In section |
| :- | :- | :- |
| How the project is labeled in the sidebar | Name and icon | General |
| The model for Claude in the project conversation | Coordinator | General |
| The model and effort level for new threads | Threads | General |
| Standing rules given to every new thread | Project instructions | General |
| Repositories that new cloud threads clone | Repositories in every thread | Environment |
| The environment new cloud threads run in | Cloud environment | Environment |
| The project's one-line goal | Initial goal | Memory |
| The project's memory files | Memory | Memory |
| Token use by thread | Usage | Usage |
| A project conversation where Claude has stopped responding | Restart Claude | Advanced |

Two placements are easy to guess wrong. The goal sits under Memory, although the instructions sit under General. The model is chosen in two places: **Coordinator** for the project conversation and **Threads** for new threads.